**Our stream died with an `error` event right after a strict `tool_use` block got its `content_block_stop`. That block was fully delivered, so executing it is fine, isn't it?**

No. With strict tool use (`strict: true`) on the Claude API, `content_block_stop` tells you that a block closed. It does not clear the call for execution. Whether a call is safe to run depends on how the whole stream ends.

When the stream ends with an `error` event, or with a stop reason other than `tool_use`, even a closed block must not be executed. Your case is the first of those, so leave the call alone. The calls in a streamed response are runnable only when the stream ends with `message_stop` and the stop reason is `tool_use`.